**Two ways to write a commerce agent's memory, compared**

A commerce agent, meaning an agent that simplifies buying and selling across an online catalog, needs some way to record facts that should survive across sessions. Anthropic's "A guide to the anatomy of effective commerce agents" (Ali Shazal and Matthew Koen, September 2, 2026) weighs two designs and recommends the asynchronous one.

| | Save tool called by the agent | Asynchronous extractor |
|---|---|---|
| Who writes | The agent talking to the user | A second agent in a separate thread or process |
| When | Inside a user-facing turn | At the end of each turn, or every few turns in a long session |
| Latency | Each save is a tool call, and unless the whole store is in context, a read must come first to update or dedupe | Nothing is added to the conversation |
| Attention | One more decision on every turn | The work belongs to the extractor |

The extractor reads the conversation and creates, updates, or deletes facts in the store, keeping its own working context as the session continues. On Anthropic's internal commerce memory eval suite, this design achieved 13% higher fact recall. The authors call the save tool the wrong choice for a latency-sensitive commerce agent, and they report that in their evals its competition for the agent's attention showed up as missed memories.

Separation also allows a precise prompt. The extractor sees only the user's and the assistant's text and never tool results, so a product description or a review cannot turn into a fact about the user. Its prompt lists what counts: a stated size, a dietary constraint, a fulfillment preference, a merchant's usual materialized views. It also lists what does not count, such as anything from a listing or a one-off detail.